# Briefing: Verifying an MCP Server Built on TypeScript SDK v2

**Subject.** This briefing covers the verification practice in the Node/TypeScript SDK v2 guide of the mcp-builder skill, part of Anthropic's anthropics/skills repository, with attention to MCP (Model Context Protocol) servers that are served over HTTP.

**Core practice.** The guide calls for a self-check script. The script starts the built server, exercises its tools as a client would, and returns a non-zero exit code on any failure. It should run after every change alongside `npm run build`, as in `npm run build && npm run smoke`. Tool names and assertions are adjusted to fit the particular server.

**HTTP servers.** The guide's example script talks to the server over stdio. When the server speaks HTTP, start it with `TRANSPORT=http npm start` and replace the stdio client transport with `new StreamableHTTPClientTransport(new URL("http://127.0.0.1:3000/mcp"))`, a class imported from `@modelcontextprotocol/client`.

**Manual exploration.** The MCP Inspector provides an interactive UI for trying a built Node server by hand. This command opens it:

```bash
npx @modelcontextprotocol/inspector node dist/index.js
```

**Other test styles.** The SDK documentation page `https://ts.sdk.modelcontextprotocol.io/v2/testing.md` describes more patterns, including tests that run in-process and spawn no subprocess.

**Authorization references.** A server exposed beyond localhost should have bearer authentication in front of its route, according to the guide. The modelcontextprotocol/typescript-sdk repository has three runnable server and client pairs on authorization. The `oauth` example adds OAuth login with the authorization code flow, `oauth-client-credentials` accepts machine-to-machine OAuth with client credentials, and `scoped-tools` requires different scopes for different tools.